The quarter has closed, and the head of investor communications at a private equity firm owes her limited partners a letter. The numbers and the managers' comments are already gathered, but nothing is written yet.

Anthropic's guide "The AI investment firm" covers this under drafting investor letters and quarterly commentary. Claude drafts investor letters using four inputs from the reporting pack: performance, attribution, portfolio-company updates, and portfolio managers' notes. After drafting, Claude follows a Marketing Rule skill to check the draft. The guide calls this a "first-pass check." The order is the draft first, built from the reporting pack, and then the Marketing Rule skill applied to that draft. She would therefore receive a letter drawn from the firm's own reporting material that has already been through an initial Marketing Rule pass.